While tidying the launcher for a board-game café's reservation bot, a developer deletes the `ghp_` token from the code that starts an agent run, reasoning that the attached credential store already covers GitHub. In Claude Managed Agents the two are set separately. The vault, attached with `.addVaultId(vault.id())`, holds the GitHub MCP credential. The token for a mounted repository is set on that repository resource, through `.authorizationToken(...)` in the Java SDK:

```java
SessionCreateParams.builder()
    .agent(agent.id())
    .environmentId(environment.id())
    .asyncTools(BetaManagedAgentsSessionAsyncToolsEnabledParams.builder().build())
    .addVaultId(vault.id())
    .addResource(BetaManagedAgentsGitHubRepositoryResourceParams.builder()
        .url("https://github.com/org/repo")
        .mountPath("/workspace/repo")
        .authorizationToken("ghp_your_github_token")
        .build())
    .build()
```

So the deleted line goes back in. Because the token is a per-resource setting, a session with several repositories sets it on each one. The finished params are passed to `client.beta().sessions().create(...)` in the beta namespace.